**Q: Enterprise plan. Can we set our own data retention?**

Yes. Claude Enterprise plans have custom data retention controls that can be configured. Anthropic documents them in an Anthropic Privacy Center article named "Configure custom data retention controls for Enterprise plans", which is part of the Commercial Customers collection at privacy.claude.com. That collection as a whole covers the API, the Console, and both Team and Enterprise plans, but this article's title names Enterprise plans specifically. For the more general question of storage periods, the same collection has a separate article called "How long do you store my organization's data?"